**Q: My reading is that the openshell-policy converter won't pick a winner when `port` and `ports` conflict, it just rejects the rule. Is that how it behaves?**

Yes. In the openshell-policy reference in anthropics/claude-quickstarts, `src/agentpolicy/convert.py` emits one form and refuses a rule whose two fields disagree. It does this because NVIDIA OpenShell 0.1.2's gateway put both `port: 443` and `ports: [443]` on every endpoint, and `openshell-prover`, the solver that checks a policy against its boundary, rejected such rules as `unsupported`.

The project expects the gateway and the prover to agree on one form upstream. Either the gateway would emit a single form, or the prover would accept `port` equal to the single element of `ports`.